Claude for Teachers is an Anthropic product built to help teachers be more effective in the classroom. It does two kinds of work. The first is planning: it takes class data that a teacher already has and turns it into differentiated lessons, meaning lessons in which each group of students gets work suited to that group. The second is coaching: it looks at each day's lesson and gives the teacher feedback on their own teaching.